# Worked example: pinning Claude Code logins to one Enterprise organization

An IT team manages its Macs with Jamf and its Windows laptops with Intune. Developers are about to move Claude Code from Claude Console to Claude Enterprise, and IT wants every first login to land in the right organization.

**The settings.** The team writes two keys:

```json
{
  "forceLoginOrgUUID": "<enterprise-org-uuid>",
  "forceLoginMethod": "claudeai"
}
```

The first key blocks login to every other org. It would also accept an array of UUIDs, but a single UUID has the added effect of auto-selecting that org. The second key, which can be `claudeai`, `console` or `gateway`, spares users the account-type chooser. It is recommended but optional, as the restriction works without it.

**The channel.** The pin goes out as endpoint-managed settings, meaning policy that IT places on the device through macOS managed preferences, the Windows registry or a `managed-settings.json` file. A file must be locked with OS-level permissions so users cannot change it. On enrolled devices the OS prevents tampering, a stronger guarantee than server-managed delivery gives. Timing also decides the choice: server-managed settings arrive only after sign-in, too late to catch a wrong first login.

**The second copy.** This company also uses server-managed settings. The channels do not merge, so an Owner sets `forceLoginOrgUUID` there as well.

**The result.** One developer still has `ANTHROPIC_API_KEY` in a shell profile. Instead of silently billing Console, Claude Code refuses to start and says the credential must be removed. A leftover `ANTHROPIC_AUTH_TOKEN` or `apiKeyHelper` triggers the same refusal.